**How to set up Rampify in Claude and run a first check**

These steps cover Rampify, a plugin in the Claude marketplace for SEO (search engine optimization) and AI search visibility. They follow the requirements in Rampify's listing.

1. **Create a Rampify account and add a site.** Both are required to use the plugin. The account is free to start.

2. **Note the data credits.** Keyword volumes and other data that Rampify buys are paid for with data credits. An account gets 200 free to start, and paid plans add a monthly allowance.

3. **Decide whether to connect Google Search Console.** This connection is optional. Making it adds three things: indexing status, performance data and optimization suggestions.

4. **Treat the site connection as a one-time step.** Rampify's listing says that once the site is connected, Claude can see how it appears in Google and in AI answers, plan what should be written or fixed, and measure what changed.

5. **Choose a broad or a narrow first check.** The broad option scans the site for SEO issues. The narrow option pulls every metric for one page in a single call, and those metrics include Search Console clicks, impressions and queries.

A user who wants a list of problems across the site would start with the scan, while a user with one page already in mind would ask for that page's metrics.